**How fast does Anthropic say we should patch?**

Anthropic gives two targets in "Seven security projects for defenders to start now," a December 18, 2026 post by its Cybersecurity Lead, Michael Moore. For critical flaws in internet-facing systems, the recommendation is to patch within 24 hours of the patch's release. Other vulnerabilities that are exploited or reachable should be patched within days. The post adds that a patch is not the only route to meeting those timelines, because a change to configuration or security posture can sometimes mitigate a vulnerability on its own.